**Which block shows a web search, web fetch, code execution or tool search call**

Calls to server tools show up in the `content` array of a Claude Messages API response under a fixed set of names. Web access appears as `web_search` or `web_fetch`. Code execution appears as `code_execution`, `bash_code_execution` or `text_editor_code_execution`. Tool search appears as `tool_search_tool_bm25` or `tool_search_tool_regex`. Each of these seven values goes in a `name` field that is accompanied by an `input` map, a `caller` and an `id`. The block that groups those four fields has the type `server_tool_use`.